Developer satisfaction, onboarding duration and cross-functional efficiency are indicators that Anthropic's article "How to scale agentic coding across your engineering organization" lists for measuring impact. Developer satisfaction comes from surveying engineers about time spent on repetitive versus creative work. Onboarding duration measures how quickly new hires reach meaningful productivity. Cross-functional efficiency tracks how often other teams need dedicated engineering support for prototyping and testing, and reduced dependencies can indicate broader technical capability.